`structuredContent` is the part of an MCP tool result that carries structured data. According to the mcp-builder skill's Node/TypeScript MCP Server Implementation Guide (SDK v2), the MCP spec says a result that includes it SHOULD also include the same data serialized as JSON in a text block. The guide draws two rules from this for tools that offer both output formats. In JSON mode, the tool returns the data as `structuredContent` and uses its `JSON.stringify` as the text. In Markdown mode, the tool returns only the Markdown text.